**Request one builds up state in the container, request two acts like it never happened. I believe I'm reusing the container, but how would I confirm it?**

Look at the container IDs. Programmatic tool calling on the Claude API runs Claude's tool-calling code in a code execution container (tool version `code_execution_20260120` or later), and reusing that container across multiple related requests is what maintains state between them. Monitoring container IDs is how you check that reuse is happening properly.

Record the ID for each related request and compare them. If the second request shows a different container from the first, the reuse isn't taking place, which would explain the missing state.